Claude Fable 5.1 may batch tool calls less than earlier models do, issuing fewer parallel tool calls (multiple calls within one response). The difference is most noticeable in long agent loops in which the next reads are implied and not spelled out, as in custom coding agents, bash and text editor harnesses, and computer use. Adding a prompt instruction to batch independent tool calls addresses it. Standard function calling on Claude Fable 5.1 is not affected.